# Briefing: Deploying Claude in an Organization

This briefing summarizes what Anthropic's Claude product overview says about access routes, administration, user-level controls and customization.

**Access routes.** An organization can use a Claude account or go through its own cloud provider. Anthropic names three providers: Amazon Bedrock, Gemini Enterprise Agent Platform and Microsoft Foundry.

**Administration.** Administrative tools are offered for Team and Enterprise plans. With them, admins set access team by team, manage spend limits, and control tool permissions by department. Activity streams through OpenTelemetry to the organization's SIEM, its security information and event management system.

**Controls for the individual user.** Anthropic also lists permissions control and access controls. Once a user turns on permissions settings, Claude presents its plan and waits for approval, and the user can redirect or stop it at any moment. The plan-and-approval step depends on those settings being turned on. On access, Anthropic says Claude is designed to work in the folders and tools the user allows. Asking before permanently deleting files is the default behavior.

**What staff can add.** Claude can be extended in three ways:

1. Skills: users teach Claude new skills, record them, and share them with their team.
2. Plugins: users add these from the marketplace to extend what Claude can do.
3. Custom plugins and MCPs: users build their own, including local desktop extensions.

Two of the controls above carry conditions. The administrative tools are tied to Team and Enterprise plans, and the confirmation before permanent deletion is described as a default.